An agent version in Claude Managed Agents is one fixed state of an agent, the persistent object on which model, system prompt and tools are set. A version cannot be altered. When an update changes the agent, for example by replacing its system prompt, the platform creates a new version and leaves the existing one unedited. In the Java SDK such updates go through the beta method `client.beta().agents().update(...)`, and `version()` on its result gives the new version.